At 875 lines, the mcpGraph skill illustrates a workflow too complex for Model Context Protocol (MCP) server instructions. Those instructions travel in a single place, the `instructions` field of the `server/discover` result, and their size has a practical bound. Serving such a workflow as a skill, a directory of files with a `SKILL.md` exposed through MCP resources, is the alternative that this size limit helped motivate. The proposal making that case was SEP-2640, the Skills Extension, created on 2026-04-23 and preserved as a Final historical record.